Sessions in a podcast-production assistant run for hours, and its developer wants a cache marker at the point where a large chapter-marking tool joins the conversation. Unsure where the marker goes, they put it in two places to be safe.

The tool is defined by value under the Claude API beta `inline-tools-2026-09-15`: an appended `role: "system"` message holds a `tool_addition` block with the full definition. `cache_control` may sit in one of two spots:

- on the `tool_addition` block itself, or
- inside `definition`, next to the name, description and `input_schema`.

Using both at once is not allowed, so one copy has to go. A further restriction concerns deferred tools: a definition that sets `defer_loading: true` must never carry `cache_control`. If the chapter-marking tool is later made deferred, the marker comes out of its definition.